# Decision guide: Claude made an invalid tool call

On the Claude API, Claude requests a client tool, one your code runs, through a `tool_use` block whose `input` object holds the arguments. Sometimes the attempt is invalid. A call to `get_weather` might omit the required `location` parameter. The usual reason is that Claude lacked the information needed to use the tool correctly. Three responses are available.

**During development, improve the descriptions.** The best approach at this stage is to write more-detailed `description` values in your tool definitions and send the request again.

**To keep the conversation going, return an error result.** Put a `tool_result` block like this one in the next `user` message:

```json
{
  "type": "tool_result",
  "tool_use_id": "toolu_01A09q90qw90lq917835lq9",
  "content": "Error: Missing required 'location' parameter",
  "is_error": true
}
```

Claude can then repeat the call with the absent value supplied. Because each error result can produce another `tool_use` block, the loop that handles these calls needs a ceiling on the number of retries.

**To have inputs follow your schema, use strict tool use.** You turn it on by adding `strict: true` to your tool definitions.

| Situation | Action |
|---|---|
| You are still building the integration | Retry with richer `description` text |
| The conversation should continue | Send a `tool_result` with `is_error` set to `true` |
| Inputs should match the schema | Set `strict: true` on the tool definitions |